**Q: I want a skill for a chore I haven't done in this chat. I figure the best input for `build-agent` in the Small Business plugin is a general description of how it usually goes. Correct?**

Not according to the skill's capture guide. When the owner hasn't just performed the task, the `build-agent` skill in Anthropic's Small Business plugin tells Claude to anchor the conversation to one specific instance, on the grounds that "an abstract description produces an abstract skill." The suggested opener is:

```
Walk me through the last time you did this. What did you open first?
```

From there Claude is told to follow the actual sequence, asking what happened next rather than what usually happens. Recalling the most recent time you did the chore is the input it is looking for.